**Tagged my tester's address as `name+test@example.com` to keep things tidy. Now the approval page refuses her. Why?**

The tag turned it into a different address. A Linked billing app's **Test users** list (Linked billing is in beta on the Claude API) must hold the email address of the person's Claude account, matched exactly. If her account is `name@example.com`, then `name+test@example.com` doesn't match it, so she counts as someone who isn't on the list. The one thing the match ignores is letter case: `Name@Example.com` matches `name@example.com`. Ask her which address her Claude account uses, add that address on the app's **Settings** tab in the Claude Console, and click **Save changes**.